**Commerce agent tools and existing systems**

"A guide to the anatomy of effective commerce agents," written by Ali Shazal and Matthew Koen and published by Anthropic on September 2, 2026, advises that an agent's tools should call a company's existing systems, not reimplement them. Those systems include search and ranking, the cart, the preferences and profile store, inventory, promotion and campaign engines, and sales analytics. Each encodes logic tuned over years and sees signals the model never will. At the tool boundary, that logic ends and the model's judgment begins: `search_products` returns ranked results, and the agent decides which serve the user's goal, how many to show and how to present them.